Signups counted on a Wednesday can look low next to an entire previous week, and revenue for a month still in progress can look low next to the finished month before it. Two remedies exist: restrict the data to complete periods, or match the comparison by day of month or number of days. Setting a partial period against a full one in this way is called incomplete period comparison in `/validate-data`, a skill in the data plugin that Anthropic keeps in its knowledge-work-plugins GitHub repository.